"Push hard (next 30 days)" is the part of the retail boutique example brief, from the content-strategy skill in Anthropic's Small Business plugin, that names the products to promote most. It features the bestselling category, vintage leather jackets, and a category with rising sales, 90s band tees. Each receives a "What to say" message, a recommended content angle and a timeline. For jackets, these are "Built to last. Investment pieces with character.", a behind-the-scenes sourcing story with care and styling tips, and a mid-April start for the May peak.